Letting Claude operate a browser or desktop that you run yourself takes a connection between the model and that environment. With Claude Fable 5.2 or Claude Mythos 5.2 on Amazon Bedrock, the SDK support for this connection is not something to depend on, because Anthropic's docs omit both models from its Bedrock listing. The affected pieces are the SDK classes that link browser use or computer use to your own browser or desktop.